Shoppers ask an in-store electronics kiosk where the cables are, and occasionally ask it to compare three soundbars against their room layout. The developer wants the easy turns light and the comparison turns more careful, all in one cached conversation. Reasoning is currently switched off for speed.

Claude Haiku 5.5 can vary effort, its main control over thinking, quality, latency and cost, from turn to turn. On supported platforms, a per-message `output_config` changes the level mid-conversation and preserves the prompt cache.

The kiosk's present setup blocks this. While requests carry `thinking: {"type": "disabled"}`, effort is fixed for the conversation, and a per-message `output_config.effort` naming a different level returns a 400 error. Per-turn effort needs adaptive thinking, so the developer should omit the `thinking` field or send `thinking: {"type": "adaptive"}`, then use a lower level on the easy turns to keep thinking small.